**Decision guide: how Kai chose a model and an access path**

Kai, a cybersecurity company that builds for Fortune 500 and Global 2000 enterprises, made two linked choices for its autonomous security platform. Its case study on claude.com shows the questions behind them.

**What does one model error cost?** At Kai's scale an error propagates through the pipeline, leaving a real vulnerability unremediated or an asset misattributed.

**What will buyers accept?** Co-founder and CTO Damiano Bolzoni said: "The CISOs we spoke with were not going to act autonomously on findings from a system that could not function at the level of their best analysts."

**How should candidates be compared?** Kai ran side-by-side tests on representative tasks from Continuous Threat Exposure Management (CTEM), the process of identifying, prioritizing, validating, and remediating exposures. It measured extraction accuracy, schema compliance, hallucination rate, latency, cost, and the human cleanup each result required. Kai selected Claude, and Bolzoni singled out its consistency. The case study names Claude Sonnet and Opus as the models Kai uses, without version numbers.

**Where does the data go?** Customers' vulnerability data, asset metadata, and environment context carry hard requirements about destination and access. Bolzoni called the access path to the model "a security decision in its own right." Kai chose Amazon Bedrock, which he credited with the access controls, monitoring, and compliance framework that let customers approve autonomous execution at enterprise scale.

**Where will evaluation time be spent?** Because identity, access control, and logging patterns were already in place with Bedrock, the team tested model quality against real workflows instead of working on procurement and security setup. Bolzoni added that fewer vendors means leaner infrastructure and tighter control over how customer data is handled.